`ANTHROPIC_BASE_URL`, when it is the only thing set for a Claude Code gateway, changes the route but not the credential. With no gateway credential and no company sign-in, a saved claude.ai login remains the active credential. Requests do travel through the gateway, yet the usage limits and billing of the claude.ai subscription are the ones that apply.